The Claude Code ROI guide by Kashyap Coimbatore Murali estimated what simple development tasks cost on Haiku (its pricing list names Haiku 3.5) for API users who pay per token. Quick questions, simple functions and code snippets were put at 200-500 input tokens and 10-50 output tokens, costing $0.0001-0.0003 per simple query. The author also reported two real examples: a complex architectural analysis cost $0.34, and a simple "hello world" cost $0.0003.